Chain 3 of Anthropic's Claude for Manufacturing plugin, the morning plant pulse, is built to run unattended. It asks nothing and is idempotent, meaning it can safely be run again. If last night's export did not land, it still runs and says so at the top. A plugin cannot wake itself up, so the user supplies the trigger: a scheduled task in Cowork, or Claude Code's own scheduling, pointed at "run the morning production report for yesterday". Details are in `shared/scheduling.md`.